**Calling GitHub from a machine without its command-line tool**

A platform team keeps lean Linux machines for Claude Code's self-hosted runner, and the GitHub CLI is not installed on them. Oksana, who looks after these machines, had been planning to add it everywhere just so that sessions could query GitHub.

She may not need to. Claude Code 2.1.287 (October 1, 2026) gave the self-hosted runner a built-in `gh api` command. It has clear limits: it is REST only, it serves sessions that use Anthropic-managed git, and it applies on macOS and Linux machines where the GitHub CLI is not installed.

Her sessions use Anthropic-managed git and need only REST calls, so they qualify. Version 2.1.288 (October 2, 2026) improved the built-in further: a refused gh command began printing its `gh api` equivalent, and `--paginate` began following every page of a repository's lists.